Three teammates on a mobile app project compare screenshots in chat. All of them were locked out of Claude Code with "Your organization has disabled API key authentication", yet each message ends differently, and they wonder whether they have three separate problems.

It is one error, shown in Claude Code v2.1.169 or later. The recovery hint after the `·` changes according to where the rejected key came from, and it takes one of five forms:

```text
Run /login to sign in with your claude.ai account
Unset ANTHROPIC_API_KEY to use your claude.ai account instead
Unset ANTHROPIC_API_KEY and run /login to sign in with your claude.ai account
Unset the apiKeyHelper setting and run /login to sign in with your claude.ai account
Sign in again with your claude.ai account
```

Each teammate should follow the hint on their own screen, since a colleague's fix may target a key source they don't have.